**The Working Session of the MCP Filesystems Working Group**

The Working Session is the meeting listed in the charter of the Model Context Protocol (MCP) Filesystems Working Group. Its frequency is biweekly, its duration is 60 minutes, and its purpose is technical discussion and proposal review. The cadence is provisional: it is subject to change once the first working session sets it, so the biweekly frequency should not be treated as final.